The **Report desktop usage to this organization** switch controls Claude Desktop usage reporting in the Enterprise Admin Console. It sits under **Organization settings > Desktop 3P > Telemetry & updates**, and an administrator stops reporting by turning it off. With the switch off, the session and token counts on the **Desktop usage** page are hidden. Hiding is not deletion: counts and records that Anthropic has already stored remain stored. Removing them is a separate action, which starts with the **Delete** button next to **Stored usage data** on the same settings page.